# How to work with HTTP headers, outgoing and incoming, in the Anthropic TypeScript SDK

**Step 1: leave the version header alone unless you need to change it.** The SDK sends `anthropic-version` for you, set to the API version for the major SDK version you installed. The request options (the second argument) can replace it for one call with `{ headers: { "anthropic-version": "My-Custom-Value" } }`, at the risk of incorrect types and other unexpected or undefined SDK behavior.

**Step 2: chain a raw-response method.** Most methods return an `APIPromise`, a promise with two extra methods that expose the `Response` from `fetch()`.

**Step 3: use `.withResponse()` when you also want the parsed message.**

```typescript
const { data: message, response: raw } = await client.messages
  .create({
    max_tokens: 1024,
    messages: [{ role: "user", content: "Hello, Claude" }],
    model: "claude-opus-5-6"
  })
  .withResponse();
console.log(raw.headers.get("request-id"));
console.log(message.content);
```

The body has been read and parsed by the time this resolves. A `stream: true` request or a file download is the exception: `data` then holds the stream or `Response`, still unread.

**Step 4: use `.asResponse()` when the body is yours to process.** Swapping it in yields only the `Response`, delivered once the headers of a successful response arrive. The body stays untouched for your own parsing or streaming logic.

**Step 5: catch failures.** An error status never comes back as a value to inspect. `.asResponse()` and `.withResponse()` each throw an `APIError` in that case, so wrap the call in `try`/`catch`.